For AI agents that run long tasks, Claude Academy teaches three techniques in sequence. Efficient use of tokens comes first, so that the agent can finish its work. Server-side compaction follows as a way to keep the agent working, and the memory tool comes third, for saving details the agent will need later. These lessons sit in the course "Give Claude the right context", within the module titled "Keep an agent inside its context window".